A Claude Tag session can send authenticated requests to an outside service without ever receiving the secret involved. The Bundle holds the secret, and Claude Tag attaches it to the session's requests to that service instead of handing it over. This stored secret is called a Bundle credential. In the Claude API it appears as the `BetaClaudeTagBundleCredential` object, which is the response of the beta Update Bundle Credential endpoint.